Visitors to a natural history museum will photograph exhibit placards and ask a guide app follow-up questions. The developer had planned to retype every placard by hand, trim the collection catalog to fit, and maybe have the model draw illustrations.

Claude Sonnet 5.5 removes two of those chores. It takes both text and images as input, so the photo itself can go into the request. Its context window, the amount it can read at once, is 1M tokens, which leaves ample room for catalog text. Drawings are not possible, since the model produces text only, up to 128K tokens per response on the synchronous Messages API.

For recent discoveries, the relevant date is June 2026. That month is both the training data cutoff and the reliable knowledge cutoff, meaning the point through which the knowledge of Claude Sonnet 5.5 is most extensive and reliable.